**Encryption and identity in a Claude Enterprise MCP tunnel**

Two separate questions apply to traffic between claude.ai and a private Model Context Protocol (MCP) server: which parts of the path are encrypted, and who checks the caller. A Claude Enterprise MCP tunnel answers them differently.

The path begins with a connection that the tunnel client, running in your network, opens outward to Anthropic and keeps open. When a member uses the connector, Claude's request travels over that connection to the tunnel client, which passes it, still encrypted, to the proxy. The proxy decrypts it, locates the route (the named pointer to a server's internal URL) and forwards the request to the MCP server. The response retraces those steps.

TLS covers the stretch from Anthropic to the proxy. The proxy's server certificate comes from the `setup` component, which also creates the certificate authority (CA) that signs it. Using a setup token, `setup` adds that CA to the tunnel, which is how Anthropic can verify the certificate. Scheduled runs of the component renew the certificate. Unless you use your own certificates, `setup` depends on the tunnel certificate API, which is in beta.

The final hop follows the route's URL. If it starts with `http://`, traffic between the proxy and the MCP server is unencrypted.

Identity is a different matter. A tunnel serves only the organization that created it, yet it does not authenticate callers. Each MCP server should therefore require authentication through OAuth. When the authorization server is itself private, OAuth sign-in can be set up through the tunnel as well.